**A trend chart that loses a team**

An analytics engineer at a bank joins monthly Claude chat project reports on team names. After one team is deleted, its rows show no name and drop out of the chart. She also cannot find member identifiers in some responses.

In the response of the Claude API's Get Chat Project Usage endpoint (`GET /v1/organizations/analytics/apps/chat/projects`, Claude Enterprise plan, `read:analytics` key), these fields depend on the request. `user_id` is present only when the request grouped by it, using `group_by[]=user_id`. Likewise, `rbac_group_id`, the identifier of an RBAC (role-based access control) group, appears only with `group_by[]=rbac_group_id`. Alongside it, `rbac_group_name` gives the group's display name when name resolution is available, but it is null if the group has been deleted or its name could not be resolved. `rbac_group_id` remains the stable key, so she joins on it and uses the name only as a label.